A freelance recruiter already understands that linking her note-taking account to Claude lets it work with her call notes. Her question is whether the link stops there, or whether it includes anything for contacts, stored items and workspaces too.

The Meeting.ai connector for Claude goes beyond its meeting tools. Seven more tools appear in its Claude marketplace listing, and their name prefixes place them in three groups:

```
contacts_search
contacts_update

drive_rename
drive_search
drive_tag

workspace_list
workspace_set_active
```

The two contact tools are `contacts_search` and `contacts_update`. Drive has three, `drive_rename`, `drive_search` and `drive_tag`. For workspaces there are `workspace_list` and `workspace_set_active`. Together with the ten tools that begin with `meetings_`, they bring the total to 17. The recruiter's starting step is to connect Claude with her Meeting.ai account.